A human resources specialist knows exactly how an onboarding tracker should work. She has heard that AI can write code, yet she has no idea what to do with code once it appears on her screen. Spring.new was shaped by that gap. According to Anthropic's customer story, the company recognized that AI models could generate functional code but that existing solutions still required technical expertise. CEO Amitay Gilboa explained the reasoning: "We believe that people who are not developers still have a lot to say about what tools they need. If we allow them to make their imaginations a reality, we can unlock so much potential for businesses." Spring.new's platform, which uses Claude on Google Cloud's Vertex AI, lets business teams build custom applications through natural language prompts without coding expertise.